# How to page through a chat with the Claude Compliance API

The Get chat messages endpoint of the Claude Compliance API retrieves one chat's message history and file metadata. These steps read a long chat in pieces.

**1. Address the chat.** Put its tagged ID, such as `claude_chat_abc123`, in the path. Send the `anthropic-version` header. The `x-api-key` header is listed as optional.

**2. Choose a page size.** The `limit` query parameter takes a number from 1 to 1000. Leaving it out returns the full result set in a single response, so set it whenever you want pages.

**3. Choose a direction.** With `order=asc`, which is the default, messages within the response run oldest-first. With `order=desc`, they run newest-first.

```
GET /v1/compliance/apps/chats/claude_chat_abc123/messages?limit=200&order=asc
anthropic-version: <version>
x-api-key: <your key>
```

**4. Move forward.** A cursor is a value that marks your position in the results. Take `last_id` from the most recent response and send it as `after_id` to get the next page.

```
GET /v1/compliance/apps/chats/claude_chat_abc123/messages?limit=200&order=asc&after_id=<last_id>
```

**5. Move back when needed.** Take `first_id` from the most recent response and send it as `before_id` to get the previous page.

```
GET /v1/compliance/apps/chats/claude_chat_abc123/messages?limit=200&order=asc&before_id=<first_id>
```

Treat both cursors as opaque strings. Pass them back as received, and do not parse or interpret what they contain, because their format may change without notice.